An analyst named Hye-jin is preparing a monthly report on her company's published connector in the Claude connector directory. In the developer portal at claude.ai/directory/manage she sums the rows that split calls by Claude product, gets a figure well below the headline count, and suspects a bug.

The mismatch is expected. The headline **Tool calls (30d)** card counts `tools/call` requests over 30 days. The Usage by product table differs from it in four ways: it covers only 7 days, it drops low-volume rows (those with fewer than 50 calls), it shows only a fixed set of Claude surfaces, and it excludes Anthropic's internal monitoring traffic. Its call counts therefore won't add up to the 30-day total.

Hye-jin reports the card's figure as the monthly volume and uses the product table to compare surfaces. Both sets of metrics are in beta and can lag by up to 24 hours.